**Q: I want a usage tag called "cost center" in Claude Desktop on 3P, and nobody should be able to create a project without it. Doable?**

Yes, with a different spelling of the name. In the `usageTags` setting, a tag's `name` can be up to 64 letters, digits, dots, hyphens, and underscores. A space isn't among those characters, so use something like `cost-center`. To make the tag mandatory, set the optional `required` field to `true`, and users must then fill it in to create a project:

```json
{
  "usageTags": [
    { "name": "cost-center", "required": true }
  ]
}
```

The `required` field concerns project creation. Chats, sessions, and scheduled tasks outside a project are controlled by a separate field, `chatsAndSessions`. Usage tags are in beta and need Claude Desktop 18.57950.1 or later.